Anthropic's find-and-fix loop, described in "Using LLMs to secure source code" (May 27, 2026), divides its six steps into setup and repetition. Threat modeling and building a sandbox are the setup. These two are typically done once per codebase and revisited when the underlying system changes. Discovery, verification, triage and patching are the four steps that repeat, and a team runs them as a loop against its source code.